**Twenty operations, nine paths, five tags**

Twenty operations spread over nine path templates and five tags (groupings of related endpoints): those are the totals that the Zoom plugin for Claude records for one Zoom product area. The largest tag is Api Connector, with 7 operations. Cisco/Polycom Rooms and Room Template hold 5 apiece, Account holds 2, and Participant is the smallest with 1. These counts appear in the plugin's `crc.md` file and describe the Zoom Conference Room Connector API.